**Q: Period close with the Breezing connector: what can Claude do?**

Four capabilities of the Breezing connector apply to closing a period of crypto accounts. Claude can start balance calculations and net gain or loss calculations. It can generate token reports and account reports. It can trigger the sync to your accounting platform; Breezing books journals to Xero, QuickBooks Online and Bexio. It can also lock closed periods. Breezing's listing in the Claude marketplace says that each tool that changes data is flagged and that Claude asks for your confirmation before writing. Deleting records is not available through the connector, since destructive actions stay in the Breezing dashboard.